While drawing a permissions diagram for a design review, a security architect gets stuck on one box. Some piece of the month-end automation must be creating the final workbook, and he needs to record which piece it is and what else it can reach.

In the Month-End Closer managed-agent template from Anthropic's anthropics/financial-services repository, that piece is the `poster` worker, labelled the Write-holder. Its tools are `Read`, `Write` and `Edit`, and it is the only one of the template's three tiers with `Write` or `Edit`.

Two limits go in the same box. First, `poster` has no connectors, so the read-only internal-gl connector stays with the `rollforward` / Orchestrator tier. Second, `poster` does not touch untrusted documents, meaning the supporting invoices and vendor statements that only `ledger-reader` handles. What it writes is the close package, `./out/close-package-<entity>-<period>.xlsx`.